Years of using AI models produced no real use cases in one founder's actual work until skills and connectors came along, by his own account to Anthropic on the Claude SMB Tour, a series of free small business workshops. Lina Ochman cited him in September 2026 while describing attendees who had not yet gone beyond Claude chat. The founder was Quentin Durr, who spent 18 years in banking before leaving to commit fully to a growth systems company he co-founded.